**I assumed mismatches between an agent's domains and the environment's hosts only show up when a tool runs. Why was my session update rejected?**

That mismatch is caught earlier. In Claude Managed Agents (beta header `managed-agents-2026-04-01`), a cloud environment with `limited` networking applies its `allowed_hosts` to `web_search` and `web_fetch`. If an enabled web tool lists an `allowed_domains` entry that falls outside `allowed_hosts`, session creation fails with a 400 error, and a session update that adds such an entry fails the same way. You have two remedies: add the host to the environment's `allowed_hosts`, or drop the entry from the tool's `allowed_domains`. When adding a host, remember that an `allowed_hosts` entry matches one exact host unless it starts with `*.`.